# Drawing Static Images with the Zoom Layers API

The Layers API in the Zoom Apps SDK lets an app build immersive video layouts and camera overlays. The Layers API reference in the partner-built Zoom plugin, part of Anthropic's knowledge-work-plugins repository on GitHub, describes `drawImage` as the method for static images such as backgrounds, overlays and borders:

```typescript
drawImage(options: DrawImageOptions): Promise<DrawImageResponse>
```

One option is required: `imageData`. It must be a standard JavaScript `ImageData` object, which carries a width, a height and the pixel bytes. A base64 data URL is not the right input. The usual way to obtain an `ImageData` object is to paint on a canvas and read the pixels back with `getImageData()`.

Three options are optional. `x` and `y` set the position and default to `"0px"`. `zIndex` is a number that sets stacking order and defaults to `1`. Both position values are of type `PixelValue`, which accepts a string such as `"100px"`, a percentage such as `"50%"`, or a raw number. They are measured from an origin of (0, 0) at the top-left corner, with X growing to the right and Y growing downward.

```javascript
const canvas = document.createElement('canvas');
canvas.width = 1280;
canvas.height = 720;
const ctx = canvas.getContext('2d');
// ... draw on canvas ...
const imageData = ctx.getImageData(0, 0, canvas.width, canvas.height);

const { imageId } = await zoomSdk.drawImage({
  imageData,
  x: 0, y: 0,
  zIndex: 0
});
```

The promise resolves to `{ imageId: string }`. An app keeps that string, because removing the image later means passing it to `zoomSdk.clearImage({ imageId })`.